During a dependency sweep, a shift-scheduling product's developer drafts a change that strips every Claude model with a 4 in its version from the allowed list, on the theory that only the 5.x names are still current. Two customer integrations would lose their model.

The theory is wrong for five models. These 4.x-generation Claude models remain current and Active:

| Alias | Context window | Max output |
|---|---|---|
| `claude-opus-4-8` | 1M | 128K |
| `claude-opus-4-7` | 1M | 128K |
| `claude-opus-4-6` | 1M | 128K |
| `claude-sonnet-4-6` | 1M | 128K |
| `claude-haiku-4-5` | 200K | 64K |

All five aliases can stay on the allowed list. The three Opus models and Claude Sonnet 4.6 match the size limits of the current 5.x models, while Claude Haiku 4.5 is smaller on both counts. For the latest information, the developer can query the Models API, for example with `client.models.list()` in the Python SDK.